**Resumable Messages: resuming later instead of right away**

Resumable Messages (Claude API beta, `resumption-2026-10-08`) don't require the next request to follow a pause at once, provided the application has stored enough. It needs the request, the complete blocks received so far, the latest `container` ID if there is one, and the last resumption token. That token expires after 24 hours. Incomplete text should be stored as well, because the turn may have to be continued without a token.